The only marketer at a small climate company has a task list that keeps growing, several posts unwritten, and outreach waiting. She wants to see what a comparable firm has handed to software.

Charm Industrial, a small carbon removal company, uses marketing operations agents powered by Claude. Anthropic's case study on Charm names three jobs that these agents do: managing marketing backlogs, generating blog post drafts, and supporting outbound communications. The case study says this automates tasks that previously required dedicated staff time. Her three problems match those jobs closely. For blog posts, what the agents produce is drafts, and for outbound communications their role is described as support. Automated marketing operations through AI agents is one of the three results the case study highlights for Charm.